**A ten-minute job requested by Claude's code**

Ten minutes is too long when the caller is code that Claude is executing, since that code waits only around 4 minutes for a tool result. Marking the call as running doesn't help, because async tools on the Claude Messages API exclude calls from code execution. Start the job, answer before the time is up with a final `tool_result` that says the job is still going, and have the output available for a subsequent tool call. This pattern applies to programmatic tool calling.